Shared-hosting domains, where anybody can put up content, are poor choices for a Claude Managed Agents (beta) sandbox to reach, and so are patterns that begin with `*.`. The sandbox can upload to any permitted host, so each entry should be a host you run yourself or have reason to trust. Apply these criteria when you write `allowed_hosts` (Java and PHP: `allowedHosts`; C# and Go: `AllowedHosts`) for a `limited` environment.